An event-tent rental firm has two awkward moments in its chat: customers ask for bouncy castles, which it does not stock, and they want prices before naming a date or guest count. Its developer assumed that sample dialogues in a prompt were only for simple questions with simple answers.

In a Claude support prompt, sample interactions can also include guardrails (rules on what the assistant does and avoids) and tool calls. The Python `EXAMPLES` string in Anthropic's customer support agent guide does both. One sample turns down commercial insurance, which the fictional Acme Insurance does not sell. Another gathers vehicle and driver details ahead of using the quoting tool.

The tent firm can mirror the first like this:

```python
EXAMPLES = """
<example 1>
H: Do you rent bouncy castles?

A: Unfortunately, we don't offer those. We do rent tents, tables and lighting.
Would you like to hear more about them?
</example 1>
"""
```

A second sample would ask for the date and guest count before the pricing tool is used.